**Q: Claude Code says `Dependency "<dep>" is not installed`. Fix?**

The plugin declares a dependency that isn't installed. Either install the dependency from your shell or uninstall the plugin that needs it:

```shell
claude plugin install <dep>@<marketplace>
```

There's another route when the dependency's marketplace, the catalog Claude Code installs it from, isn't registered yet. Add that marketplace, then run this in your Claude Code session:

```text
/reload-plugins
```

The reload installs the dependency if it can be resolved. Replace `<dep>` with the name from the error and `<marketplace>` with the name of the marketplace that lists it. The `claude plugin install` command runs at a shell prompt, while `/reload-plugins` is typed inside a session.